**Q: So `iq_deal:write` means I can create and edit deals in Zoom IQ through the API, yes?**

The listed APIs don't include creating or editing a deal. According to `classic-scopes.md`, the classic OAuth scope reference in the Zoom plugin of anthropics/knowledge-work-plugins, the only write API under `iq_deal:write` and `iq_deal:write:admin` is Delete activity from the deal. Both scopes are described as "View and manage deal activities". Their remaining entries are the three read APIs that the `iq_deal:read` scopes also list: List deals, Get deal information and Get deal activities. All four APIs additionally appear in a version marked [Deprecated].